An agent loop for computer use on the Claude API must work out which desktop action each response block requests, and must expect more than one per turn, since calls often arrive in groups. Under `computer_toolset_20260801`, the action is the `name` of the `tool_use` block: `left_click`, `type`, `screenshot`, `zoom` and so on. The block also includes `"toolset_name": "computer"`, which identifies the call as a member of the computer toolset.